**Q: Not a lawyer. How will claude-for-legal's reg-gap-analysis skill show me a deadline it isn't sure of?**

This AI Governance plugin skill reads `## Who's using this` in the plugin's CLAUDE.md. If Role is Non-lawyer, any uncertain date, deadline, phase-in, threshold or effective date (one that would carry `[verify]` or `[verify-pinpoint]` inline) is replaced with "effective date: confirm with counsel" or "threshold: confirm with counsel". The items are collected in a final section titled "Things I'm not certain about — ask your attorney to confirm before relying on this:", listing what Claude said, what is uncertain and why it matters to the gap. The reason is that someone who doesn't know what `[verify]` means reads a tagged date as simply the date. Lawyer-role users keep the inline `[verify]` tags.